# How to Keep a Set of Open Workflow Runs in Go

A session in Claude Managed Agents (beta) can have several workflow runs open at once. A workflow run is the execution of a program that the agent wrote to coordinate many agents. This guide tracks which runs are open from a Go client.

**1. Add a run on `workflow_run.created`.** The event means that the agent started a run. In Go it carries `WorkflowRunID` (a `wrun_…` value), `Name`, `Description` and `Phases`. Each declared phase has an `ID`, a `Name` and a `Description`. `Phases` is always there, though it may hold nothing, and a description that the workflow didn't give is `""` in Go (`null` in JSON).

**2. Remove it only on `workflow_run.status_ended`.** Between those two events the run is open, paused or not.

**3. Check for an empty ID on errors.** All `workflow_run.*` events include the run ID. The single exception to its having a value is a `workflow_run.error` for which no run was created: Go shows `""`, where the JSON has `null`.

This helper takes values that you have already read from an event:

```go
func track(open map[string]bool, eventType, runID, errType, errMsg string) {
	switch eventType {
	case "workflow_run.created":
		open[runID] = true
	case "workflow_run.error":
		log.Printf("run=%q %s: %s", runID, errType, errMsg)
		// runID == "": no run started, so there is nothing to track.
		// Otherwise the run stays in the set.
	case "workflow_run.status_ended":
		delete(open, runID)
	}
}
```

The error branch deletes nothing. `workflow_run.error` reports a run's error or a refused start, and its `Error` has a `Type` and a `Message` that you can safely log. If the run goes on to end in `error`, the same error appears again on `workflow_run.status_ended`, which is where the entry is removed.